Ibrahim maintains an internal gateway that sends requests to several Claude models for different teams. He wants declined requests retried on a substitute, but he has no wish to keep a hand-written table of which model backs up which.

In the beta Claude Messages API, `fallbacks` is the opt-in server-side retry on substitute models when the requested model declines for policy reasons. Instead of a list, it accepts the string `"default"`, which requests the requested model's server-defined default fallback configuration.

```json
{
  "fallbacks": "default"
}
```

Some models don't support fallbacks. On such a model, a request with `"default"` runs on the requested model alone, so a declined request stays declined, and Ibrahim's gateway still has to handle that outcome. An explicit list of fallback models behaves differently there: it returns a 400 error.